**Q: A coworker told me the PandaDoc plugin for Claude ships with seven named skills. Is that right, and what are they called?**

Your coworker has the count right. The PandaDoc plugin's page in the Claude marketplace shows seven skills, the ready-made components for specific tasks, under "What's included":

- `pandadoc-contract-register`
- `pandadoc-documentation`
- `pandadoc-engagement-tracker`
- `pandadoc-followup-list`
- `pandadoc-html-design`
- `pandadoc-renewal-radar`
- `pandadoc-signing-velocity`

Going by the listing's descriptions, they handle, in that order, a register of signed contracts, product and developer questions, per-recipient signing progress, follow-up messages, HTML document design, upcoming renewals or expiries, and a signing pipeline report.